# Comparison: what an unset permission policy means on each platform

Leaving a permission policy out of a Claude Managed Agents request doesn't leave the tools without one. A default fills the gap, and it depends on the kind of toolset and on the platform. The feature is in beta under the header `managed-agents-2026-04-01` and is offered on four platforms: the Claude API, Amazon Bedrock, Claude Platform on AWS, and Claude Models on Google Cloud (Anthropic managed). On Amazon Bedrock, some of the behavior differs.

| Toolset sent with no policy | API default | Amazon Bedrock |
| --- | --- | --- |
| Agent toolset | `always_allow` | `auto`, or `always_ask` where `auto` isn't available |
| MCP toolset | `always_ask` | `auto`, or `always_ask` where `auto` isn't available |

Custom tools, which your application runs itself, default to `always_allow` in the API.

The names describe what happens to a tool call. With `always_allow` it runs without a check, with `always_ask` it waits for your approval, and with `auto` the server determines whether to allow it, deny it, or ask you.

Consider the shortest agent toolset entry, written for the Python SDK:

```python
tools = [{"type": "agent_toolset_20260401"}]
```

The entry is valid, because `default_config` is an optional field. On the Claude API it enables the toolset with `always_allow`. Sent to Amazon Bedrock, the same entry results in `auto`, falling back to `always_ask` where `auto` isn't available. To choose the policy yourself, set `default_config.permission_policy` on the entry.